**Two Unlink buttons with different reach**

A company runs a tutoring app, a grading app and a test app. One school has dropped grading but still uses tutoring, and an administrator wants to cut off only the grading app without writing code.

With Linked billing in Claude Platform OAuth (beta), the Claude Console has **Unlink** in two places, visible only to members with the Admin role. They end different sets of connections, the records that tie a customer's Claude organization to their user profile:

* **The app's Overview tab:** under **Linked customers**, the customer's row menu has **Unlink**, which affects that app alone.
* **The User profiles page:** **Unlink** appears in a profile's row menu and at the top right of the profile's own page. It ends the profile's connections to every app that the company has, including test apps.

The administrator should open the grading app's Overview tab, which leaves tutoring connected.